**Q: Our frontend sits on a spinner until text arrives, and calls go through LiteLLM. Should I worry about that when switching to Claude Sonnet 5.6?**

Yes, your setup needs attention. The Claude Sonnet 5.6 migration includes a step to show progress and avoid timeouts, and it applies if any one of these is true:

- You stream thinking summaries.
- You use LiteLLM.
- You have a client that waits for text.

You match the second and third conditions. The step holds for Messages API code from every starting model, whether that is a Sonnet model or Claude Haiku 5.5 or Haiku 4.5. Try the progress display and timeout handling in a development environment before you switch production traffic to Claude Sonnet 5.6.